A procurement manager at a retail company gets a request from the brand team for an AI video tool. The company has already committed spending with Anthropic, and he wants to know whether this purchase can count against that before he sets up anything new.

For Runway, it can. Runway is available through the Claude Marketplace, where it is listed as a creative AI platform powered by Claude. The listing states that an organization with an existing Anthropic commitment can apply that commitment to buying Runway. That option depends on already having a commitment, which his company does. To start, the listing page offers a "Request to buy" option, and it invites organizations to "Contact our team to find the right path for your organization." His next step would be to submit that request and raise the existing commitment.